**Paycor WISE Assistant in Claude: An Overview**

Paycor WISE Assistant is a plugin in the Claude marketplace that links Claude to Paycor's workforce intelligence experience. The assistant behind it, Paycor's WISE Assistant, is AI-powered and has three stated jobs: it helps users complete Paycor workflow tasks, find workforce insights, and get answers to HR and payroll questions.

The intended audience is HR administrators. The plugin's listing describes it as giving them "a faster, more intuitive way to work with HR, payroll, time, attendance, and reporting information." Those five areas describe the kind of information the plugin is meant for.

Users work with the plugin in natural language. They can ask questions about their workforce, look for answers about HR functions, and receive guidance on administrative tasks, provided those tasks are among the supported ones. All three activities take place inside Claude, so the user does not leave Claude or switch between applications to do them.

What the plugin returns is not the same for everyone. Its responses, and the actions it makes available, reflect the user's Paycor account and role, the user's permissions, the company's configuration, and the services that are enabled. Two administrators with different roles, or at companies with different enabled services, can therefore find different answers and different actions open to them when they use Paycor WISE Assistant in Claude.